**A two-line tolerance for locating suggestions**

Two lines in either direction is the tolerance used to decide whether a document line belongs to a review suggestion. The test compares the line's number, `lineNum`, with `targetLine`, the first number extracted from the suggestion's `lineRef` text. For "Lines 17-24", that extracted number is 17.

```javascript
const match = s.lineRef.match(/Line[s]?\s*(\d+)/);
if (match) {
  const targetLine = parseInt(match[1]);
  return Math.abs(targetLine - lineNum) <= 2; // fuzzy match nearby lines
}
```

This fuzzy match is how the document-critique template in Anthropic's playground plugin connects suggestions to lines.